**Custom tools in the `anthropic_beta_agent` data source**

Anthropic's Terraform provider, published as `anthropics/anthropic` and in public beta, manages an Anthropic organization and its Claude Managed Agents resources as code. Among its data sources is `anthropic_beta_agent`, which retrieves one Managed Agents agent by its required `agent_id`. The agent's tools come back in a read-only list named `tools`, and a custom tool in that list is described by the nested schema `tools.custom`.

Four attributes make up a custom tool entry, all of them read-only. Two are plain text: `name` and `description` are both Strings. The third, `input_schema`, holds the JSON Schema for the custom tool's input parameters. The fourth, `permission_policy`, is a set of nested attributes that carries the permission policy for this tool.

The type of `input_schema` deserves attention. Much of this data source is built from nested attribute objects, each with a schema of its own, but `tools.custom.input_schema` is declared as a String. The provider defines no nested schema beneath it, so the JSON Schema for the parameters arrives as a single string value.

The `permission_policy` attribute of a custom tool carries a condition. It can be absent when no policy was set for the tool, and that absence has a defined meaning: it stands for `always_allow`. A custom tool that shows a `name`, a `description` and an `input_schema` but no `permission_policy` is therefore governed by `always_allow`.

Because the provider is beta pre-release software, Anthropic notes that breaking changes may require updates to a configuration as development continues.